**`third_party_switch_off` and `user_switch_off`**

`third_party_switch_off` and `user_switch_off` are reasons on a `not_requested` line in the Claude Desktop diagnostic report. Both mean that the `CLAUDE_CODE_AUTO_MODE_SERVER` variable turns off the provider's review, the check in which the model provider behind an LLM gateway judges Claude's actions in Auto mode. The fix is the same for either reason: remove the variable from the test device, then start a new session for the next test.